In a live online auction, bidders ask short questions about a lot while the clock runs down. The help widget uses Claude Fable 5.2, and users complain that answers feel slow.

Comparative latency ratings, which rank models against the current lineup, point to alternatives. Claude Fable 5.2 is rated Moderate, and so is Claude Opus 5.6, so swapping one for the other stays in the same tier. Claude Sonnet 5.6 is rated Fast and costs $2 input / $10 output per million tokens. Claude Haiku 5.5 is rated Fastest, with prices from $0.10 / $0.50 per million tokens.

For the widget, Claude Sonnet 5.6 or Claude Haiku 5.5 fits the speed goal. The ratings are relative and don't promise a response time: actual latency depends on prompt length, output length, and thinking effort, so the developer should examine those three as well.